Before writing any automated tests, Hannah Greenberg would like to poke around a recipe-search tool server she has just compiled, looking at it by hand the way one might click through a new app.

The MCP Inspector serves that purpose. It is an interactive UI for manually exploring an MCP server, and for a built Node server one command opens it:

```bash
npx @modelcontextprotocol/inspector node dist/index.js
```

The part after the package name, `node dist/index.js`, is the command that runs her built server, so she runs `npm run build` first to produce `dist/index.js`. The Node/TypeScript SDK v2 guide in Anthropic's mcp-builder skill offers the Inspector for manual exploration, alongside the scripted self-check that it says to run after every change.